**Three error codes and a 401: a lookup table for Linked billing apps before and after launch**

With Linked billing, a beta feature of the Claude API, a customer links their organization to your app, and Anthropic charges that organization for the requests you bill to it. While an app moves from testing to live, four signals come up. Each one points to a different cause.

| Signal | Where it appears | Cause |
| --- | --- | --- |
| `access_denied` | Received by your app | The app isn't live yet, and someone who is missing from its **Test users** list tried to link. The approval page refused them, and they returned to your app. |
| `linked_billing_required` | A billed request | Anthropic has limited your organization to billing customers, the link points to the organization that owns the app, and the app has been published. |
| `user_profile_billing_not_authorized` | A billed request | A test user was removed, which ended the connection to the organization being billed. |
| `401 authentication_error` | A request | The request used the access token of an ended connection. It can appear in place of the previous error. |

Notes on the rows:

* Before launch, **Who can link** is fixed at **Test users only**. You can't loosen it, so the fix for `access_denied` is to put the person on that app's own list.
* For an organization limited to billing customers, a link to the owning organization functions only in the **Testing** status.
* After a removal, new requests that bill the affected organizations typically stop within about 10 seconds.

The beta header for Linked billing is `user-profiles-billing-2026-10-01`, and it is required only on requests that send `billing_policy`.